**Work item versus session: which one has `metadata`**

A work item is the unit that a poller claims from a self-hosted environment's work queue in Claude Managed Agents (beta). It identifies the session by ID, which the Python SDK exposes as `work.data.id`. It does not include that session's `metadata`. Developers who stage files often expect their S3 paths or commit SHAs to show up on the work item, but those references live on the session, which has to be retrieved separately with `GET /v1/sessions/{session_id}`.